`ANTHROPIC_AUTH_TOKEN` is a risky way to hand an Anthropic SDK client a Linked billing customer's OAuth access token (Claude Platform OAuth, beta) if `ANTHROPIC_API_KEY` could be set in the same process. A client that reads the token from that variable sends the API key in its place, and the request then isn't limited to the customer. Passing the token as the client's authentication token when you build the client avoids the swap, because such a client sends only the token.